You may run `claude --permission-mode auto` and find the Claude Code session in Manual mode anyway. Possible causes are an unmet availability requirement, such as an unsupported model or a settings file that disables auto mode, or a temporary server-side shutoff by Anthropic. In these cases Claude Code starts the session in Manual instead. The same substitution occurs when the choice of `auto` came from a settings file or from the built-in default.